**I figured auto-generated test cases in the Anthropic Console were a black box: Claude guesses what each variable should hold and you take what you get. Is that how it works?**

That belief is mistaken. In the Anthropic Console's Evaluate feature, announced on July 9, 2024 for testing prompts against a range of inputs, you can view Claude's understanding of the generation requirements for each variable and adjust it. Doing so gives you finer-grained control over the test cases that Claude generates. The resulting test cases can also be modified as needed before you run them.